Kwame supports a retail chain's regional offices and keeps a separate wrapper script for each region, just to hand a region code to the script that sets up a local MCP server's environment.

In Claude Desktop on 3P, `envHelperArgs` replaces the wrappers. This string array in a `stdio` entry of `managedMcpServers` passes arguments, in order, to the `envHelper` script. Left unset, it passes none.

```json
"envHelper": "/opt/tools/env.sh",
"envHelperArgs": ["--region", "north"]
```

An argument cannot be empty or contain a double quote, a percent sign or a control character. Secrets do not belong here, because arguments are visible in the app log and to other processes on the device. Kwame's script should fail when a needed argument is missing, since a version that does not know this setting passes none. A value delivered by a bootstrap server needs user approval unless machine-scoped device management set that server's address; `trustBootstrapDelivery` overrides that default.